An engineer inherits a Claude API integration and is asked to improve its prompt caching. The opening task is to read the code that constructs `tools`, `system` and `messages` and list each input that ends up in them, such as fixed instructions, session data or a timestamp. Every item on that list then gets one label: never-changing, per-session, per-turn or per-request. These two activities are called tracing the prompt assembly path and classifying inputs by stability.